**Q: I'm reading through the Go weather server example for MCP and I'm a bit lost. Why does getting one forecast take two HTTP calls, and how much does it return?**

The `get_forecast` tool in the Model Context Protocol (MCP) tutorial's Go server needs the first call to find the address for the second. It starts by requesting `https://api.weather.gov/points/{latitude},{longitude}` from the National Weather Service API and reads the forecast URL from that response's `properties.forecast` field. It then fetches that URL to get the forecast periods.

The output covers the next five periods at most, or fewer if fewer are available:

```go
var forecasts []string
for i := range min(5, len(periods)) {
	forecasts = append(forecasts, formatPeriod(periods[i]))
}

result := strings.Join(forecasts, "\n---\n")
```

The `formatPeriod` helper turns each period into text with its name, temperature, wind and detailed forecast, and `\n---\n` separates the entries.